**Logging a memory call in one line**

To show what an agent did with its persistent notes, a log line needs the operation and the target. The `_format_tool_arg` function in the Claude Cookbook context engineering example (March 20, 2026) finds both in the input of a Claude API memory tool call. For the target, the Python code tries one key, falls back to a second, and ends with an empty string if neither exists:

```python
tool_input.get("path", tool_input.get("old_path", ""))
```

So `path` has priority over `old_path`. The operation comes from the `command` field, and the helper shows `"?"` if that field is missing.